An onboarding specialist at an inventory-management company tested a shorter welcome flow, and more newcomers finished the key first action. Her manager wants to declare victory, but she is unsure the test measured enough.

Her caution matches the metrics-review skill in the product-management plugin of Anthropic's knowledge-work-plugins repository. It says to A/B test activation flows and measure the impact on retention, not just on activation rate, the share of new users who first experience the product's core value. So she should check whether users in the new flow keep coming back. The skill gives three more practices. Track activation rate for every signup cohort. Measure time to activate, the gap from signup to activation, where faster is almost always better. Build onboarding flows that guide users to the activation moment.